**What does a Cowork project actually hold, beyond a list of tasks?**

Each classic project in Claude Cowork has four things of its own:

- **Instructions** are tone, formatting, or rules that help guide how Claude works on all tasks in the project.
- **Scheduled tasks** are recurring tasks that are specific to the project.
- **Context** is material for Claude to reference, which can be a local folder, a linked chat project, or a pasted URL.
- **Memory** is the context Claude remembers from your work within the project.

A newsletter project, for example, could have a house style as its instructions, a recurring drafting job as a scheduled task, and a folder of past issues as context.